A procurement analyst is filling in a vendor comparison sheet, and one column asks for the release stage of each safety offering. For Anthropic's Enterprise Frontier Safeguards (EFS), the entry as of November 23, 2026 is public beta. Anthropic described EFS as "now in public beta" in the closing note of its interview with Todd Lohr, KPMG US Vice Chair and Head of Client Technology & Innovation, published on that date.

EFS is Anthropic's offering for detecting sophisticated misuse, which Anthropic says remains compatible with zero data retention. KPMG had an early look at it, and Lohr spoke of its benefits largely in the future tense, saying it "will allow us to move faster, with confidence." The analyst should record the date beside the stage, since public beta was the status on November 23, 2026.